# Request audit: reading a Claude Haiku 4.5 call one field at a time

Before a ticket-tagging service changes its model ID to `claude-haiku-5-5`, every part of its Messages API request deserves a look. Claude Haiku 5.5 launched on October 7, 2026 as Anthropic's most capable model tuned for high-volume and latency-sensitive work, with a 1M token context window, 128k max output tokens, and adaptive thinking with the effort parameter. The launch notes warned that code written for Claude Haiku 4.5 can break on it.

| Part of the old request | Behavior on Claude Haiku 5.5 |
|---|---|
| `temperature`, `top_p`, or `top_k` | Can return a 400 error |
| `budget_tokens` (manual extended thinking) | Can return a 400 error |
| Assistant message prefill | Can return a 400 error |
| Thinking blocks sent back after a change to `system`, `tools`, or earlier turns | Can return a 400 error |

The code that handles the response needs the same audit. Adaptive thinking is on by default for Claude Haiku 5.5, so a response can begin with `thinking` blocks, and a parser that treats the first block as the tag will read the wrong thing. The text of those blocks is omitted unless the request sets `thinking.display` to `"summarized"`.

Token counts are the last item. Claude Haiku 5.5 uses a tokenizer that produces more tokens for the same text, so counts recorded for these tickets on Claude Haiku 4.5 understate what the new model will report. The service should measure its tickets again on Claude Haiku 5.5 and update any threshold expressed in tokens.